Dmitri is about to hand-write signature checking for the tokens Claude sends to his insurance firm's proxy, with a copy of the public keys pasted into the code.

A Claude Tag gateway, the service you run between Claude and your internal systems, should use a standard JSON Web Token (JWT) or OpenID Connect (OIDC) library instead. Dmitri configures it with these values:

- Issuer, matched exactly: `https://identity.anthropic.com/agents`
- OIDC discovery document: `https://identity.anthropic.com/agents/.well-known/openid-configuration`
- Signing keys, the JSON Web Key Set named by `jwks_uri` in that document: `https://identity.anthropic.com/agents/jwks.json`
- Algorithm: ES256 and nothing else

When a token arrives with a key ID the gateway doesn't recognize, the gateway should fetch the key set again before it rejects the token. A pasted copy can't do that.